**More refused clicks and more reviewed commands**

More clicks refused on a Mac, and some apps limited to view only, are the expected results of newer safety rules for computer use on macOS. A separate change means that a larger share of Bash and PowerShell commands gets reviewed when auto mode is on. The Claude Code changelog records both under version 2.1.336.